A client walks into a Wrocław litigator's office with a lawsuit that was just served on him and a box of papers in no order. The litigator must work out what is being claimed, how strong the defense looks and what happened when.

The `spory` skill (Polish for "disputes") in the Lawtern plugin for Claude supports litigation and proceedings before authorities under Polish law. For this file, the relevant tasks are analysis of a statement of claim or pleading, assessment of chances, a response to the claim, and a case-file chronology. The chronology work also extends to criminal files. For other stages and other clients, the listing names the reply, the objection, the appeal and the statement of claim itself. An assessment of chances from Lawtern is informational, since the listing states that answers do not constitute legal advice.